**Deciding whether to rebuild or to deploy the stack**

A CDK deploy without an image rebuild is the right action for one file: `infrastructure/lib/claude-code-stack.ts`. A Docker image rebuild without a CDK deploy is what follows a change to the agent's code, prompts or scaffold, namely `claude_code.py`, `bedrock_entrypoint.py`, `src/*.py`, `prompts/` and `frontend-scaffold-template/`. This division is set out in a table in the CLAUDE.md of `anthropics/riv2025-long-horizon-coding-agent-demo`, the unmaintained repository built for the AWS re:Invent 2025 demo.